**Q: Formulas don't click for me until I see numbers. Could you walk through Reciprocal Rank Fusion on a tiny case?**

Claude Academy's course on Claude with Google Cloud's Vertex AI has one for its hybrid RAG pipeline. Reciprocal Rank Fusion gives each chunk the sum of `1 / (k + rank)` over the result lists. The constant `k` is typically 60, but this example sets it to 1 for clearer results.

Vector search returns sections 2, 7, 6 in that order, and BM25 keyword search returns 6, 2, 7:

- Section 2 (ranks 1 and 2): 1/(1+1) + 1/(1+2) = 0.833
- Section 6 (ranks 3 and 1): 1/(1+3) + 1/(1+1) = 0.75
- Section 7 (ranks 2 and 3): 1/(1+2) + 1/(1+3) = 0.583

Higher scores rank first, so the final order is 2, 6, 7.